**My manager wants the cost options for our Claude API workload sorted into "safe" and "needs a quality review." How would you split them?**

The safe group is the free wins, which cut spend without lowering output quality. They are prompt caching, token hygiene (trimming unneeded tokens), a prompt audit against the model you currently run, and batch processing. Two caveats apply: batch processing adds latency, and context editing, a token-hygiene lever, didn't save money in Anthropic's measured runs.

The review group is the tradeoffs, which exchange cost for intelligence. These are model choice, effort level, output caps and session budgets, an elapsed-time clock shown to the model, and multimodel architectures such as an advisor or an orchestrator.

Behind both groups, set a workspace spend limit as the backstop.